Priya runs a six-person bookkeeping firm on a Claude Team plan. At home she pays for a Pro plan, where Claude can fetch the one-time sign-in numbers that websites send her while it works in a browser. She wants to know whether her staff can do the same at work.

They can. On December 18, 2026, Anthropic's Claude changelog announced that having Claude find two-step verification codes during a browser task is generally available on Team plans. A two-step verification code is the extra code a site asks for partway through a task. The feature was already available on Pro, Max, and Ultra plans, which is why Priya met it first on her personal account. On either plan, Claude finds the code in a connected app, like email, and fills it in only once the user gives their OK.